**All I want from signing in with Claude is the user's name and email address. What do I ask for?**

Request `openid`, `email` and `profile` together. Signing in with Claude (beta) supports four scopes in total, `openid`, `email`, `profile` and `offline_access`, and both client types can request any of them.

The `openid` scope is the foundation: it gets you an ID token that identifies the person who signed in. Adding `email` puts the person's email address into that token, and adding `profile` puts their name into it. Neither works alone, because each needs `openid`. For your case, the `scope` value would be:

```
openid email profile
```